**Filtering workspaces by user profile in Go**

To narrow a workspace listing by user profile, Go code uses the `user_profile_ids` filter. To find a plugin ID in organization skills analytics, it reads `plugin_id`. These two names came with a workspace error code, `storage_capacity_reached`, and with typed errors for the eligibility list methods. All four additions belong to the Anthropic Go SDK release of 2026-12-07, version 2.19.0.